**Does the Redis session store example rewrite the whole transcript as one value every time a message is saved?**

It doesn't. In the reference `RedisSessionStore` for the Claude Agent SDK for TypeScript, a transcript is a Redis list of entries. Each `append()` call issues an `RPUSH` onto the list together with an index update, and both go in a single `MULTI`. Reading is one range command: `load()` runs `LRANGE 0 -1`, which fetches the entire list. Since these lists are unbounded, expiry is up to you, for instance with `EXPIRE` in a subclass. If an `append()` fails, the failure is logged and surfaced as a stream error message without blocking the conversation, so monitor for those. The adapter is reference code to copy, not maintained for production.